**How to start a Claude Code cloud session from the terminal**

A cloud session runs a Claude Code task in a cloud VM instead of on your computer, so it keeps going after you close your laptop.

1. **Confirm your plan.** Cloud sessions are available on Pro, Max, Ultra, and Team plans. Enterprise users need a premium seat or a Chat + Claude Code seat.

2. **Confirm the GitHub side.** A cloud session depends on GitHub. Cloning a repository in an Anthropic-hosted environment requires it, and so does creating a pull request.

3. **See what is still local.** In the project directory, run:

   ```
   git status
   ```

4. **Push what the task needs.** The VM clones your current directory's GitHub remote at your current branch. Your local checkout is not copied, so uncommitted changes and commits you haven't pushed won't be there. Commit any of your own configuration that the task relies on, too.

5. **Start the session** with `claude --cloud` followed by a description of the task:

   ```
   claude --cloud "Write tests for the invoice parser"
   ```

**The exception to step 4.** When the repository has no git remote, or the Claude GitHub App isn't installed on it, Claude Code uploads your local repository instead of cloning from the remote.

As an example of the usual case, suppose your last three commits exist only on your laptop, and the repo has the Claude GitHub App installed. If you start the session without pushing, the VM clones a branch that lacks those commits, and Claude can't see the code you wanted tested. Pushing first puts them in the clone.